When a screen share doesn't update in a Windows app using the Zoom Video SDK, the Zoom plugin's troubleshooting table for screen shares points to a status that the app left unhandled. Subscribing only when a new share begins misses the moment when a paused share comes back. The listed fix is to subscribe at both points in `onUserShareStatusChanged`: on `ZoomVideoSDKShareStatus_Start` and also on `ZoomVideoSDKShareStatus_Resume`.